**I'm new to the Small Business plugin from Anthropic. When I have Claude draft a proposal and something about the job is unknown, how does it decide to come back to me with a question?**

The plugin's proposal-builder skill sets two conditions for asking about a gap, its term for a missing piece of job information. The answer has to materially change the price, and you, the owner, have to be able to get that answer quickly. When both hold, Claude is told to ask. The skill's sample questions for thin notes include the square footage of the space and whether the existing ductwork is staying. The only other permitted route for a gap is to assume in writing in the proposal, used when the job needs to move.